**Q: Claude Science says it made my plot, but the preview is just blank at the office. Did the analysis fail?**

A blank preview can be a network problem. Claude shows previews using `*.claudeusercontent.com`, so when a figure, table, or other preview in Claude Science (beta) stays empty or refuses to open, your network, VPN, or security software may be blocking that domain. You have two fixes: ask your IT team to allow `*.claudeusercontent.com`, or try opening the preview from another network.